A reviewer on Anthropic's DevRel team is checking a colleague's personal workflow before it is published, and she wants a list of what must be stripped out of notes first written for coworkers. The pull request template of anthropics/claude-code-playground, the team's public GitHub repository of Claude Code setups, skills and demos, gives that list in two items of its Pre-flight checklist:

```
- [ ] No internal codenames, go-links, internal URLs, Slack links or employee-only docs
- [ ] No secrets, internal email addresses, customer data or internal metrics
```

The first item covers internal names and pointers: codenames, go-links, internal URLs, Slack links and documents meant only for employees. The second covers the sensitive content itself: secrets, internal email addresses, customer data and internal metrics. She searches the entry for all nine kinds, and the boxes stay unticked until none remain.